**From token to live video in Unity with the Zoom Video SDK**

To take a Unity user into a Zoom Video SDK session with media running, one published example proceeds as follows:

1. Get a token with `await tokenClient.FetchVideoToken(sessionName, userName)`.
2. Set up the SDK with `zoomSdk.Initialize(initParams)`.
3. Listen for the join event with `zoomSdk.OnSessionJoin += HandleSessionJoin`.
4. Enter the session with `zoomSdk.JoinSession(sessionName, userName, token)`.
5. Turn on audio with `zoomSdk.GetAudioHelper().StartAudio()` and video with `zoomSdk.GetVideoHelper().StartVideo()`.

These steps form the body of `JoinVideoSession` in the Unity Session Join Pattern, which the Zoom plugin for Claude includes in its video-sdk skill in anthropics/knowledge-work-plugins.